A ticket-resale marketplace runs a support bot whose traffic spikes on concert announcement days. The bot has handled those peaks comfortably on Claude Opus 5.5, and the team assumes the same headroom will be there after pointing it at Claude Fable 5.2.

That assumption needs checking. Claude Fable 5.2 has a rate limit of its own, which isn't shared with Claude Opus 5.5, and the token limits at every tier are lower than those for Claude Opus 5.5. A workload sized against the Opus allowance may therefore not fit under the Fable one.

The team should look up its rate limits for `claude-fable-5-2` and compare them with the bot's peak token volume before any production traffic leaves `claude-opus-5-5`. Doing that ahead of the next announcement day shows whether the busiest hour fits within the new limits.